# Scribd's AI Metadata Project, Stage by Stage

Anthropic's case study of Scribd, Inc. describes how the company came to generate metadata (descriptive information such as titles, descriptions and categories) with Claude. The stages ran roughly as follows.

**Stage 1: Finding the gap.** Scribd, Inc. determined that about 70% of user-uploaded content on Scribd and Slideshare had missing or low-quality metadata, primarily descriptions. Users struggled to find relevant material because of it.

**Stage 2: Scoping and experiments.** John Strenio, a Data Scientist on Scribd's Applied Research team, led the opening phase. His team tested language and summarization abilities across various models. Strenio recalled that one difficulty was "evaluating the quality of the models and the prompts we were using."

**Stage 3: Human evaluation and narrowing.** The team ran extensive human-led evaluations and relied heavily on Scribd's content operations department to assess the AI-generated metadata. As the list of candidate models shrank, attention moved to scaling, throughput and cost.

**Stage 4: Scale-up.** With Claude selected, the work grew to process over 100 million documents, according to Anthropic's case study, which also credits the generated metadata with helping address the 70% gap.

**Stage 5: New placements.** Descriptions first produced gains on document pages. At the time of the case study, Scribd, Inc. had seen similar improvements after adding them to homepage recommendations, and it was preparing to bring them into search results.

**Stage 6: A reusable playbook.** Also at the time of the case study, the company was developing a playbook from this work, meant to apply to other types of metadata and content enhancements.